Sunil, a freelance bookkeeper, wrote his own services page. He has no style guide, calls the same people "clients" in one paragraph and "customers" in the next, and buries his offer near the bottom.

Without brand guidelines, the `brand-review` skill in Anthropic's Marketing plugin runs a generic review in three parts. Clarity asks whether the main message is clear within the first paragraph, whether sentences are concise, whether the structure is logical and whether any statements or references are ambiguous. Consistency looks at tone, formatting and terms, with no switching between synonyms for the same concept. Professionalism checks for typos, grammatical errors and awkward phrasing, a tone appropriate to the intended audience, and claims that are supported or substantiated. Sunil's buried offer falls under clarity, and his alternating nouns fall under consistency.